**I've just come across message threads on the Claude API. What should I know before designing around them? I'm hoping a thread lives forever.**

A thread doesn't live forever: message threads last for a limited time, so your design has to allow for a thread ending. You use them through a `thread` field, which has its own rules, and there are SDK helpers, so look for the one for your language before writing your own handling. Some features are unsupported with threads, which makes it important to check what your app depends on. The Message Threads documentation page covers thread lifetime, replay, what ends a thread, `cache_control` on a thread, the effect on price and rate limits, and availability.